**What fails when a kept-thinking condition is broken**

A compaction block from the Claude API (beta, `compact-2026-09-04`) is still accepted on later requests when a condition for kept thinking doesn't hold. The failure falls on the kept thinking, the thinking blocks in turns after the block, at the first later request that sends it. On models with preserved thinking, such as claude-mythos-5-1, the compaction request also runs the prefix check, which tests thinking against the conversation that produced it. A changed `system` or `tools`, or an edited message, can thus fail the compaction request too.